**Relative-path sources and pre-install details**

A relative-path source in a Claude Code `marketplace.json` entry points to plugin files inside the marketplace itself. It is the only source type for which Claude Code can read the plugin's `plugin.json` before the plugin is installed. With any other source type, such as `github` or `npm`, users see only the fields written on the entry until they install the plugin.

```json
{ "name": "formatter", "source": "./plugins/formatter" }
```